TestChimp MCP lists several tools whose names concern environments and configuration. The two that name ephemeral environments are `get-ephemeral-environment-status` and `destroy-ephemeral-environment`. The others in this group are `get-eaas-config`, `get-branch-specific-endpoint-config`, `get-git-folder-mapping` and `get-bunnyshell-workflow-job-logs`. They appear among the tools in the Claude marketplace listing for TestChimp, a QA platform for coding agents.